**Q: How far back does the engagement part of a Common Room account plan look, and what is it trying to find out?**

A: The window is the last 90 days. In the engagement analysis step of the Common Room plugin's `generate-account-plan` command, Claude is told to pull all organization activity from that period, capped at 50 activities. It is then asked to identify three things from that activity: whether engagement is growing, stable or declining; which contacts are most active; and which channels those contacts are engaging through. The findings go into the plan's Engagement Analysis section as a trend summary, which also includes a comparison to 90 days prior if that data is available.